**Built-in browser from web and mobile**

The built-in browser, the browser that comes with Claude Desktop, can handle a task that you start away from your desk, from the web or a mobile device. If it's your preferred browser, one condition has to be met first: Claude Desktop needs to be open and online on your computer.